**Q: My MCP SEP feels finished. Can I flip it to In-Review, and will I have to present it somewhere?**

Your sponsor makes that move, and you will present. SEP-1850, accepted on 2025-11-28, gave the sponsor of a Model Context Protocol (MCP) proposal, or SEP, the responsibility for initiating formal review. The sponsor is the Core Maintainer or Maintainer who champions the SEP, and when the SEP is ready that person moves it from `Draft` to `In-Review`.

The sponsor also raises the SEP to the Core Maintainers. That means ensuring it is presented at the Core Maintainer meeting and that both the author and the sponsor present. Before advancing the proposal, the sponsor checks that quality standards are met.